A pull request at a car-rental company pastes a fresh block of certificate settings at the bottom of a config file so that Claude can reach a new fleet-availability server. The file already has a similar block that the reservations server depends on.

In a Claude Enterprise MCP (Model Context Protocol) tunnel, all routes (names mapped to internal servers) share one set of proxy settings. They live under `gateway.config` in the chart values, or in `config/mcp-proxy.yaml` on Docker Compose. A change for one server must keep what the others need, and it reuses any existing `upstream` key. A dot in a setting's name marks a nested key, so `upstream.tls.include_system_cas` in chart values looks like this:

```yaml
gateway:
  config:
    upstream:
      tls:
        include_system_cas: true
```

The reviewer asks the author to merge the new setting into the existing `upstream` block and leave the reservations settings in place.